An MCP client is the protocol-level component in the Model Context Protocol (MCP) that talks to a server. Clients are created by a host application, which instantiates them so that it can communicate with particular MCP servers. The pairing is one to one: each client handles a single direct communication with a single server. People interact with the host application, while the client does the work of enabling the server connection on the host's behalf.